**`webinar-allow-attendee-chat` and `webinar-attendee-status`**

`webinar-allow-attendee-chat` and `webinar-attendee-status` are webinar-specific events of the Zoom Meeting Web SDK, listed in the Meeting SDK webinars reference of the partner-built Zoom plugin (anthropics/knowledge-work-plugins). The first fires when webinar chat permissions change. The second fires when the attendee count updates, and its payload gives the count in `payload.attendeeCount`. Both are handled with `client.on(...)` on the embedded SDK client.

```javascript
client.on('webinar-allow-attendee-chat', (payload) => {
  // Chat permissions changed
});

client.on('webinar-attendee-status', (payload) => {
  // Attendee count updated
  console.log('Attendees:', payload.attendeeCount);
});
```